**Nested models in `Anthropic::BaseModel`**

A nested model in the Anthropic Ruby SDK is an `Anthropic::BaseModel` subclass used as the type of a field in another `Anthropic::BaseModel`. The field then holds a nested object. In the code below, `required :origin, Airport` makes `origin` an Airport with its own `code` and `name`, and `alternate` shows that a nested field can be optional and nullable too.

```ruby
class Airport < Anthropic::BaseModel
  required :code, String
  required :name, String
end

class FlightSearch < Anthropic::BaseModel
  required :origin, Airport           # Nested object
  optional :alternate, Airport, nil?: true
end
```